**Shift handover note: MCP tunnel behind the forward proxy (example)**

*An illustration of how an operator might hand over unfinished work on a Claude Enterprise MCP tunnel with several installs.*

**Cluster A, Helm.** Setup failed earlier. A failed setup comes ahead of every other case, so I ran setup again after the HTTP forward proxy was configured, and it passed. The Owner has revoked the setup token. Still open: finish the install that failed, finish the rest of the repair, and run the tunnel client's `doctor` check.

**Host 1, Docker Compose.** This stack was already running, so it needed the change applied, which is done. It needs `doctor` too.

**Host 2, Docker Compose.** This is a new install begun with the add-a-host steps, so continue them from where I stopped. A new install that hadn't begun that way would follow the Helm or Docker Compose setup instead, which includes revoking any setup token as soon as setup passes.

**Certificate authority (CA) audit.** Print a fingerprint for every install:

- Cluster A and the stopped install that shares its cluster, each with its own name and cluster context
- Each Docker Compose install, from its own deployment directory

Host 2 is an added host, so it uses Host 1's CA. The forward proxy's CA isn't expected among the fingerprints. The Owner compares the results with **Certificates** on the tunnel's page.

**If a listed CA has no known origin.** Follow the procedure for revoking an unused certificate with an Owner. It first checks whether the CA is an old one that an install still serves. Should the CA remain unexplained, also start the compromised MCP tunnel response, whether or not the Owner has revoked it.